`claude_gen_file_...` and `claude_artifact_version_...` IDs refer to tool-generated files and artifact versions in the Claude Compliance API. A 404 `not_found_error` on either means that the ID in the path matches nothing readable through the API. Generated files and artifacts are usually deleted with the chat in which they were created, with some exceptions. This includes the case in which a user deletes the chat in claude.ai.